**`input_schema` generation by reflection in the Go tool runner**

`input_schema` is the JSON schema of a tool's parameters. The Claude Go SDK's tool runner, a beta helper that executes Claude's tool calls, generates it by reflecting on the handler's input struct and its `jsonschema:` tags. This struct:

```go
type CalculateSumInput struct {
	A int `json:"a" jsonschema:"required,description=First number"`
	B int `json:"b" jsonschema:"required,description=Second number"`
}
```

yields an object schema with `"integer"` properties `a` and `b`, each carrying its description, plus `"required": ["a", "b"]`.